**Planning a Claude Managed Agents session that spawns 8 subagents per phase over 5 phases. Only 8 are ever active together, so I'm under the concurrency cap?**

The cap doesn't count active threads only. A multiagent session (beta) allows at most 25 child threads, and idle ones are included. A thread is a subagent's own event stream and history, and it persists after the subagent reports so that the coordinator can send follow-ups. Three phases of 8 leave 24 threads, so phase four runs into the limit.

Archive finished threads as the session goes on to make room for more. Where a later phase continues earlier work, the coordinator can also send a follow-up to an existing subagent, which retains its prior turns.